Notifications about a customer-managed key (CMEK) on Claude Platform depend on why the workspace can't use the key, which you hold in your own key management service. If the key is revoked or disabled, Anthropic usually sends an email. If the key management service simply can't be reached, nobody is told. The outage still has effects: after up to an hour, requests to the workspace fail.